**Decision guide: which credential should manage organization webhook endpoints?**

Organization webhooks, a beta feature of the Claude API, send events about your organization to URLs that you register with the Admin API. Three kinds of credential can manage those endpoints, and they differ in reach.

| Credential | List or get | Create, update, delete, replace signing secret |
| --- | --- | --- |
| Admin API key | Yes | Yes |
| `org:admin` access token scoped to a workspace other than the default workspace | No | No |
| Any other `org:admin` access token | `developer` or `admin` role | `admin` role only |
| Personal or service account key scoped to the organization | `developer` or `admin` role | `admin` role only |

The roles in the table are the account's organization role.

Consider a provisioning script that registers an endpoint for bucket check results. An endpoint gets the event types named in its `enabled_events`, and that list is set on create or update, so the script performs writes. It needs an Admin API key, or a role-dependent credential whose account is an `admin`.

Suppose the team later wants the same endpoint to hear about customer-managed encryption keys that its key management service keeps refusing, or about restrictions and bans on user profiles. Changing `enabled_events` is an update, so the same write permission applies. Note that Anthropic doesn't send the user profile events, although an endpoint can be registered for them.

An inventory job that only reports which endpoints exist can run with a service account key whose account holds the `developer` role. A token tied to a non-default workspace suits neither job, despite its `org:admin` scope.